**Q: I clicked connect on an AWS role in Claude Tag and all I got was "Couldn't connect the role. Try again." What did I get wrong?**

Possibly nothing. In Claude Tag's **Federated agent access** dialogs, that message means the request failed for a reason the dialog doesn't name, and the cause is most often temporary. The same applies to these related messages:

- "Couldn't connect the gateway. Try again."
- "Couldn't add the gateway to the bundle."
- "Couldn't connect the identity. Try again."
- "Couldn't register the authorization server. Try again."
- "Couldn't connect the authorization server. Try again."

Repeat the action once more. If the same message comes back, contact your Anthropic account team.